**Refining a summary over several turns**

A policy researcher's script sends Claude on Amazon Bedrock the message "Summarize this long text:" with a report attached. The summary misses a theme, so the script sends a follow-up request with three parts: the original message, Claude's summary, and a new message beginning "The summary needs more focus on".

That follow-up repeats the entire report. Without prompt caching, Claude must redo the same preprocessing on the repeated message that it discarded moments earlier: tokenizing the prompt, creating embeddings for each token, and adding context from surrounding text.

Prompt caching exists to solve this inefficiency. The initial request writes the preprocessing work to a cache, and the follow-up, which includes the same first message, can read it from there. The researcher gains the most by sending refinements promptly, because the cache lives for 5 minutes.